**Q: What support does `k12-lesson-differentiation` give below-level social studies students by default, and does that change if my class already knows how to source?**

The default in Anthropic's skill is a guided annotation frame as the primary below-level scaffold, either SOAPS (Source, Occasion, Audience, Purpose, Subject) or HAPP (Historical context, Audience, Purpose, Point of view). That default holds unless the teacher confirms that sourcing, asking who produced a source, why and under what conditions, is established practice in the class. With that confirmation, Claude is told to shift the below-level scaffold toward contextualization support. For a lesson that targets corroboration, such as comparing two sources, sourcing plus contextualization is treated as the prerequisite baseline, and scaffolding builds from there.